# Worked example: a cleanup script after the `id` deprecation in the Anthropic Go SDK

A Go script deletes old resources and logs the `id` in each delete response. It is being brought up to anthropic-sdk-go 2.27.0 (2026-12-22).

**Step 1: skills and message batches.** Version 2.22.0 (2026-12-14) added resource-named fields to delete responses and deprecated `id`. The script now logs `skill_id` after deleting a skill and `message_batch_id` after deleting a batch. Version 2.26.0 (2026-12-21) applied the pattern to more delete responses. Webhook events changed the same way in 2.22.0: named IDs such as `session_id` were added and `data.id` was deprecated.

**Step 2: telemetry destinations.** Here the change went further than deprecation. `telemetry_destination_id` was added in 2.22.0, and from 2.24.0 (2026-12-16) the API's delete response carries it instead of `id`. That release brought telemetry destinations out of beta; the beta resource stopped sending a beta value by default and took the same fields as the generally available API. The script's pre-delete health check moves to these paths:

```
delivery_health.traces.last_error
delivery_health.traces.last_error_at
delivery_health.traces.last_success_at
```

**Step 3: Claude Tag.** Its delete responses gained resource-named ID fields, with `id` deprecated, in 2.25.0 (2026-12-18). Claude Tag Bundles were expanding in the same period: read-only repositories in 2.22.0, then creation, renaming, credentials and domains in 2.27.0.

**Step 4: Admin API keys.** This branch is removed. Deletion was added in 2.22.0 beside read, update, list, filtering by type and principal, and `key_type`, but 2.26.0 removed the endpoint that deletes Admin API keys.